Each morning Kwame, a QA engineer, reopens the same Claude Code conversation and gets the same notice that its agent "is no longer available". He dismissed it yesterday and expected that to be the end of it.

The session ran a custom agent that Claude Code can no longer find, so it resumes with the default tools. That fallback is never saved to the session, which makes the warning return on every resume until he acts. He can re-create the agent file, or resume with `--agent <name>` naming an agent that exists.

Two cases stay silent. The built-in `claude` agent never triggers the warning, because dropping to the default toolset changes nothing for it. Sessions run with `--input-format stream-json` don't display it either, since the Agent SDK supplies their agents after startup.